# Questions and answers: recovering from a refused model switch in Claude Code

**I typed a full model ID and got `Model '...' not found`. What now?**
Look the ID up in your provider's model catalog. A model that has just launched can reach the Anthropic API before your provider or region offers it. Running `/model` with no argument lets you pick from the models available to your account.

**Can I use an alias instead?**
On the Anthropic API, yes. A model alias such as `sonnet` is a recommended way around this error there.

**Why does `/model opusplan[1m]` give me "not found"?**
Claude Code versions before v2.1.265 rejected that alias spelling in `/model`. Update Claude Code, or set the model another way: in settings, or with the `--model` flag.

**My app uses the Agent SDK. Does "not found" end the session?**
No. The `setModel()` method fails with the `Model '...' not found` message, and the session keeps running on the model it had before. If you use the TypeScript SDK, call `supportedModels()` to list the models you can switch to.

**My message is `API error: <status> ... · model not changed`. Is that the same problem?**
It is a different case. The API refused the minimal request that Claude Code sends to verify the model, and the reason has no message of its own. Read the server's explanation and act on it. With a rate limit or a 5xx status, wait and then pick the model again. Refusals that have separate wording, including "Model not found" and "Model is restricted by your organization's settings", appear under that wording instead.